Retail listings were the only thing a warehouse club's product Q&A bot checked when members asked how much children's pain reliever to give. The developer had written a scraper that handed the first matching page to Claude Opus 4.7, and wants something sturdier than one unverified page.

Give the application web search, such as the web search tool, and add the medication dosing block for Claude Opus 4.7, a `<medical_guidance>` section in the system prompt. It sets two steps, finding the label and then confirming it:

```text
If web search is available, Claude uses it to find the product's label and confirms it against an official copy of the same label, such as DailyMed.
```

The blocks for other Claude models set the same two-step check. It runs before Claude answers, so it adds latency and search costs. Paste the complete block exactly as written.